**An old tutorial tells me to send `files-api-2025-04-14` with my Claude file calls. I'm starting a fresh Ruby project. Should I follow it?**

Skip that step. `files-api-2025-04-14` is the beta header from the period when the Claude Files API was in beta, and that period is over. Ruby code on version 1.64.0 or later of the Anthropic SDK doesn't send the header and calls `client.files` instead. For a new project, install 1.64.0 or newer and write calls such as:

```ruby
file = client.files.upload(
  file: Anthropic::FilePart.new("Draft agenda", filename: "notes.txt", content_type: "text/plain")
)
```

Anything you copy from that tutorial that still carries the header was written for the beta and should be moved over to `client.files`.